Scanning code automatically for security problems, running penetration tests and remediating vulnerabilities are grouped together in AWS Agents for DevSecOps, a plugin that brings two AWS agents into Claude Code. Of those two agents, the one assigned to this group of tasks is AWS Security Agent.